`organization_role` is the service account setting that must be `admin` when a pipeline manages Claude API organization resources through Anthropic's beta Terraform provider (`anthropics/anthropic`). The pipeline authenticates by Workload Identity Federation, using a federation rule that targets this service account and carries the `org:admin` scope. Only the Claude Console can create a rule with that scope.